Taking someone out of a group and removing them as a member look similar, but Admin API user management treats them as different permissions on an Enterprise Admin API key. Group membership edits, together with creating, renaming, and deleting groups, call for the `write:rbac_groups` scope. Member removal sits with role changes, invite creation and withdrawal, and the beta action of signing a member out everywhere, all of which call for `write:members`.